**Q: How do I get debug logs out of the Zoom Video SDK on web, and see which events actually fire?**

The debugging tips in the Zoom plugin for Claude cover both. SDK logging is enabled by requesting a logger client at the `debug` level:

```javascript
const loggerClient = client.getLoggerClient({
  level: 'debug'
});
```

To check event flow, register a handler with `client.on()` for four events and print each payload. The events are `connection-change`, `user-added`, `user-removed` and `peer-video-state-change`:

```javascript
['connection-change', 'user-added', 'user-removed', 'peer-video-state-change'].forEach(event => {
  client.on(event, (payload) => {
    console.log(`Event: ${event}`, payload);
  });
});
```

In both snippets, `client` is the object created with `ZoomVideo.createClient()`.